A cron schedule for a Claude Managed Agents deployment names its timezone with an IANA identifier such as "UTC" or "America/Los_Angeles", and the value is checked against the IANA timezone database. The Anthropic Terraform provider describes this setting as "Required." even though it appears under the optional attributes in the schema. It is the `timezone` attribute of `schedule.cron` in `anthropic_beta_deployment`, set alongside the cron `expression`.

```terraform
timezone = "UTC"
```